The `cold-start-interview` skill of the `regulatory-legal` plugin (anthropics/claude-for-legal) follows four steps. First, it checks the existing configuration file. Second, it interviews the user, starting with Part 0, which covers role and integrations, and then asking which regulators to watch, where policies live and what is material. Third, it connects the policy folder and indexes the policies. Fourth, it writes the watchlist and the materiality threshold to the plugin's configuration file.